In Anthropic's `legal-clinic` plugin for law school clinics, the `cold-start-interview` skill writes the clinic's configuration file, CLAUDE.md, which every other skill in the plugin reads. The skill tells Claude to verify legal facts that the user states during setup, and it gives the reason: "A wrong fact written into CLAUDE.md propagates into every future output." It goes on to call catching such an error during the interview "one of the highest-leverage moments in the product." The plugin is in the GitHub repository anthropics/claude-for-legal.